A Claude Desktop user looking for an earlier chat or an earlier Claude Cowork task will still find it in the sidebar after the app moves to a single message box for both. According to Anthropic's Claude changelog, "Earlier chats and Cowork tasks stay in the sidebar." The single-box experience that leaves them there is unified Claude, the combination of chat and Cowork.